**Q: To keep one voice across segments of a QuickDesign UGC video, I assume I need a voice clone plus lipsync. True?**

No. In the QuickDesign plugin's UGC video pipeline, which assumes Seedance 2.0 R2V, voice matching happens natively inside Seedance. Segments 2..N are generated in parallel, and each call is one Seedance API hit with no TTS, voice clone or lipsync overlay.

```bash
quickdesign video generate \
  --provider seedance \
  --reference-image <segN-ref.png> \
  --reference-audio <seg1-audio.mp3> \
  --aspect-ratio 9:16 --duration <Ns> --resolution 1080p \
  --wait -o <segN.mp4> \
  -p '<@Image1 + action + dialogue + no-music + no-subs + 9:16>'
```

The `--reference-audio` flag, pointing at Segment 1's extracted audio, is mandatory. The `--reference-image` is the edited image in angle-cut style, or the same original image in single-reference style.